# Quotas and look-alikes among Claude Code usage errors

Most usage-limit errors in Claude Code report that a quota attached to your account or plan has been reached. Subscription plans come with a rolling usage allowance, and exhausting it produces one of four messages:

```text
You've hit your session limit · resets 3:45pm
You've hit your weekly limit · resets Mon 12:00am
You've hit your Opus limit · resets 3:45pm
You've hit your Sonnet limit · resets 3:45pm
```

Claude Code blocks further requests until the time printed after `resets`. The four limits differ in scope. All models share the session limit and the weekly limit, which means a different model gives no relief from either. The Opus limit covers only requests to the Opus family and the Sonnet limit only requests to the Sonnet family, so choosing a model from outside the family with `/model` lets work continue.

Three other errors resemble these but do not signal a spent quota:

- `Server is temporarily limiting requests` is a throttle applied on the server side, with no relation to plan quota.
- `The prompt to confirm went unanswered` says that a prompt asking for consent to use usage credits closed with no answer. It can appear whether or not a quota was reached.
- `Usage credits required for 1M context` is an entitlement check, meaning a test of what the plan includes.

The last of these is easy to misread. `API Error: Usage credits required for 1M context` appears when a request needs the extended context window of 1M tokens and the plan offers that window only through usage credits. Because nothing has been used up, it can show while the session and weekly allowances both have room left.